Browsing the container registry, a developer at a library consortium copies three image and chart hashes, runs the signature check, and sees it pass. He concludes that he has the right version of the software linking the catalog MCP server to claude.ai.

A passing check doesn't show that. For a Claude Enterprise MCP tunnel, older signed releases also pass the signature check, so digests picked from the registry could belong to an old release. The chart version and the three digests, for the Helm chart, `tunnel-gateway` and `tunnel-client`, come from the MCP tunnel releases page. Each digest starts with `sha256:`. He uses that version and those digests in place of the placeholders in the cosign check and in later deployment steps.

The releases page also matters if the signing identity changes: it gives the new value for cosign's `--certificate-identity-regexp` option.